Anthropic reviews the latest saved version of a Linked billing app in the Claude Platform OAuth beta. Save an edit in the Claude Console mid-review and it replaces what was submitted, even when the app is live and the review concerns an earlier change. Expect no prompt to confirm and no change of status. One limit applies during review: the homepage and non-local redirect URIs must be on domains your organization already proved. This unconfirmed, status-preserving editing applies to apps marked **Testing**, **In review**, or **Not approved**.